**`claude-fable-5-2`: what is it and what does it cost?**

That string is the model ID for Claude Fable 5.2, the most capable Claude model. Anthropic positions it for demanding reasoning and for long-horizon agentic work. Pricing is $8 per million input tokens and $40 per million output tokens, often written as $8 / input MTok and $40 / output MTok. At those rates, a job that sends 2 million input tokens and receives 1 million output tokens comes to $56. Before committing, note one condition: if your organization uses zero data retention, check the data retention requirements before you choose Claude Fable 5.2.